**Test plan for a file-writing Claude agent in Python**

The code under test is a manual loop around `client.messages.stream(...)` in the Anthropic Python SDK. Its `write_file` tool takes `path` and `contents` and sets `"eager_input_streaming": True`, under which the server doesn't validate inputs. `ROOT` is `Path.cwd().resolve()`, `run_tool` is the application's dispatcher, and `json_retries` counts turns whose tool JSON could not be parsed.

| Case | Simulated condition | Expected result |
| --- | --- | --- |
| 1 | `contents` missing from `block.input` | Tool skipped; error result whose content is `json.dumps({"INVALID_JSON": json.dumps(args)})` |
| 2 | `path` climbs out of `ROOT` with `..` | Error result "path escapes the project root" |
| 3 | `path` is absolute and outside `ROOT` | Same rejection |
| 4 | `path` follows a symlink leading outside `ROOT` | Same rejection |
| 5 | `path` is `notes/a.txt` | `run_tool` receives `{**args, "path": str(target)}` |
| 6 | `stop_reason` is `schema_enforcement_failed` | Exception raised, no tool run |
| 7 | `ValueError` three times in a row | Third failure re-raises |
| 8 | Two `ValueError`s, a success, two more | Loop survives |
| 9 | An API error | Passes through the `ValueError` guard |

An error result in cases 1 to 4 is a `tool_result` carrying `"tool_use_id": block.id` and `"is_error": True`.

Cases 2 to 4 all satisfy the schema, since each path is a string. The path is untrusted model output, and only `target = (ROOT / args["path"]).resolve()` followed by `target.is_relative_to(ROOT)` catches an escape. Case 5 confirms that the resolved path replaces the raw one.

Case 6 covers output that never matched the schema. Cases 7 and 8 check that `json_retries` raises once it exceeds 2 and resets to 0 after a good turn, so only consecutive failures of one turn add up.